A new marketing hire at an accounting firm has been asked how often the firm should publish, email clients and change its ads. He needs starting numbers for each channel.

The content cadence guidelines in the campaign-plan skill of Anthropic's marketing plugin provide them, most with a condition attached:

- **Blog**: 1-4 posts per week, depending on team size and goals.
- **Email newsletter**: weekly or bi-weekly for most audiences.
- **Social media**: 3-7 posts per week per platform, varying by platform.
- **Paid campaigns**: continuous during the campaign window, with creative refreshes every 2-4 weeks.
- **Webinars**: monthly or quarterly, depending on resources.

The social figure applies to each platform separately, so a firm active on two platforms would plan within that range for both. Paid ads keep running through the campaign window, and only the creative changes on the 2-4 week cycle.